**Q: BambooHR plus Claude: saved reports only, or custom queries too?**

Both are supported. With BambooHR connected through its Claude marketplace listing, Claude can run reports that are already saved in BambooHR, and it can build ad hoc queries, meaning one-off queries put together for the question at hand, against the company's employee data. The listing gives pulling headcount or turnover numbers before a meeting as an example of where the connection is useful. Saved reports and ad hoc queries alike run as the BambooHR user who connected, under that account's access.